**We moved our agent from Claude Haiku 4.5 to Claude Haiku 5.5 and now get 400s when we trim old messages. It never happened before. Why?**

Claude Haiku 5.5 runs the preserved-thinking prefix check on the Claude API, and Claude Haiku 4.5 does not. That check verifies that the conversation before a replayed `thinking` block is unchanged, so a harness that edits history can pass on Haiku 4.5 and fail on Haiku 5.5. As observed on 2026-10-14, the result depends on `prefix_mismatch_behavior`. In `"error"` mode an edited history returns a 400. In `"drop_block"` mode the failed blocks are dropped with reason `prefix_binding_mismatch`. With the field unset, the response carried a `thinking_mismatch_allowed` entry instead.